Customer-managed encryption key (CMEK) use can produce a `403` from the Claude Tag API (beta, Claude Enterprise organizations only) on requests that add nothing to a Bundle. Three cases exist. A replacement of repositories or plugins that only removes entries can return `403`. Deleting a credential or a domain entry can return `403`. And any request at all, including a read, can return a `403` that carries no `error_code`.